The vector database in a retrieval-augmented generation (RAG) flow receives a user's query in the form of an embedding, which is the query converted to numbers, and returns the closest vector that it has stored. The Claude Academy course "Building with the Claude API" illustrates this with a small example: a query embedded as "0.1, 0.89" goes to the vector database, and the "closest" vector that comes back is "0.295, 0.955".